**The `Gemfile` and Anthropic SDK tracing in Ruby**

The `Gemfile` decides which command prepares the Anthropic Ruby SDK for OpenTelemetry tracing. With `anthropic` listed there, update the gem; without it, add the gem. A third command, for `opentelemetry-sdk`, is run only by applications that don't use the OpenTelemetry SDK yet, so they can print spans.

```bash
bundle update anthropic        # Gemfile lists anthropic
bundle add anthropic           # Gemfile doesn't list it
bundle add opentelemetry-sdk   # no OpenTelemetry SDK yet
```